The `owner/repo` shorthand in Claude Code's `/plugin marketplace add` command always resolves to github.com. It therefore cannot point to a plugin marketplace (a repository that catalogs plugins) hosted on GitHub Enterprise Server (GHES), an organization's self-managed GitHub instance. A GHES marketplace is added with its full git URL, and HTTPS URLs are recommended. Replace `github.example.com` and the repository path with your own:

```bash
/plugin marketplace add https://github.example.com/platform/claude-plugins.git
```

GHES support in Claude Code is available for Team and Enterprise plans.